# Worked Example: Trimming the Result of a Claude API Latency Search

Consider a hypothetical Claude API workload whose team has run a measured latency search, weighing many speed changes on an eval. The baseline is the setup in production today. One chosen result differs from it in four ways: prompt caching is on, effort is lower, and two further changes, A and B, are enabled. All four sit behind flags, because experimental settings stay in the test runner or behind a flag until the search is over.

**Removal.** In the same passes as the result, the team runs four variants, each missing one change. One variant turns caching off. Another puts effort back to the baseline's level, since a changed sweep setting (model, effort, thinking or fast mode) is treated as a kept change. Removing caching, the effort change or A lengthens the wait. Removing B moves nothing measurable on what B targets, so B is taken out: the smaller set of changes is the better one.

**Addition.** Change C had been left out of the combinations, and change D had been timed on a single request without ever meeting the eval. Each is added once in those passes. C helps and D does not. C enters the result, and the check is repeated once on the new stack.

**Final re-run.** In a fresh full pass, the result falls below the quality bar. The team takes the next configuration in its tied set and re-runs it; with no tie available, the next eligible configuration would have been used. Breaking the limit on the second wait, a latency measure capped alongside the main one, would trigger the same swap.

**Applying it.** The substitute holds and is chosen. Its changes are then applied one at a time; a patch file per change is the alternative.